# Design sketch: author and reviewer roles for agents and skills on Claude Platform on AWS

A team on Claude Platform on AWS wants two IAM roles. Authors change agents and skills, and reviewers look at agents without changing either resource. All actions below carry the `aws-external-anthropic` prefix.

## Reviewer: reading agents

Two actions cover agent reads. `ListAgents` authorizes the collection at `GET /v1/agents`. `GetAgent` authorizes a single agent at `GET /v1/agents/{id}` and its versions at `GET /v1/agents/{id}/versions`.

## Author: writing agents

Authors need `CreateAgent` for `POST /v1/agents` and `UpdateAgent` for `POST /v1/agents/{id}`. Retiring an agent means archiving it, because hard deletion is not supported for agents. That step is `ArchiveAgent`, on `POST /v1/agents/{id}/archive`.

## Author: writing skills

| Operation | Route | Action |
| --- | --- | --- |
| New skill | `POST /v1/skills` | `CreateSkill` |
| New version | `POST /v1/skills/{id}/versions` | `UpdateSkill` |
| Remove a version | `DELETE /v1/skills/{id}/versions/{version}` | `UpdateSkill` |
| Remove the skill | `DELETE /v1/skills/{id}` | `DeleteSkill` |

An author granted `UpdateSkill` in order to publish versions can therefore remove versions as well.

## Reviewer: explicit denies

The first draft denied `Create*` for reviewers, which leaves version creation open because that route belongs to `UpdateSkill`. The revised role denies six actions. `CreateSkill`, `UpdateSkill` and `DeleteSkill` block every write route under `/v1/skills`, and `CreateAgent`, `UpdateAgent` and `ArchiveAgent` do the same under `/v1/agents`.